**Q: PR bar above the message box is gone in Claude Desktop Code sessions. Where's Auto-fix now?**

Look in the Changes card on the session rail, the panel of cards to the right of the conversation. Claude Desktop v2.42304.0 (2026-10-15) moved pull request controls there from the bar above the message box.

Each open pull request has its own menu with Auto-fix, Merge when ready, and auto-archive options. If you can't see the rail, use the Show session rail button at top right, and right-click a card's header to choose which cards show. This move did not apply to third-party deployments at the time of that release.